**I've spent an hour combing the proxy's output because my Claude Platform MCP tunnel never comes online. Nothing useful. Wrong place?**

Probably. For a tunnel that won't connect, begin with the logs of cloudflared, the component that makes the outbound connection to the tunnel edge. That connection is the first layer to diagnose in MCP tunnels on Claude Platform (research preview), ahead of inner TLS and upstream routing.

A frequent cause is the `TUNNEL_TOKEN`. Confirm that it is actually set, that it has not expired, and that it was copied correctly. If the token checks out, look at the other common cause: a firewall blocking outbound TCP/UDP on port 7844 to the tunnel edge.